**Host color tokens in an MCP App**

Host color tokens are the palette that Claude's client passes to an MCP App, an interactive interface shown inside a Claude conversation. They arrive as style variables, CSS custom properties such as `color-background-primary`, and they adapt to light and dark mode automatically. The design guidelines assign them to every structural element of the app: backgrounds, text, borders and icons. Brand colors still have a place, but a narrower one. A developer can use them for accents and identity, while the core UI stays on the palette that the host provides.